**An app that fetches pages, runs code and submits batches: which provider fails?**

Picture a research tool in which Claude searches the web, fetches pages, executes code, reads from the Files API and works through Message Batches. None of those five pieces runs on Amazon Bedrock. The same provider also lacks the Models API, the advisor tool, programmatic tool calling, Agent Skills through the Messages API, the MCP connector, message threads, self-hosted sandboxes, the `inference_geo` parameter and API spans for OpenTelemetry. The developer's options are to call the first-party Claude API for the missing feature or to design the work another way.